**AssumeRoleWithWebIdentity failures in Claude Tag**

`AssumeRoleWithWebIdentity` is the AWS STS call that Claude Tag's federated agent access relies on to obtain credentials for a connected AWS role. When STS refuses it, Claude reports `injection failed` with HTTP 502, and CloudTrail records an event of that name for the role, carrying an error code. The refusal means the trust relationship between the role and Anthropic's issuer is set up incorrectly. Sometimes Claude's stated reason says the sign-in was refused, yet CloudTrail holds no event. In that case, check the settings behind both the `InvalidIdentityToken` and `AccessDenied` errors.